The solo skill of Anthropic's math-proof plugin for Claude Code specifies a brief final reply once `proof.md`, the run's deliverable, has been written. Claude is told to say where `proof.md` is located and whether it resolves the problem completely. If it does not, the reply states what remains open, using the words of `proof.md` itself.